**Automating repeat work at an agency: the Brainlabs case**

Brainlabs is a media agency with offices across the US, UK, LATAM and APAC. It runs media and advertising campaigns for mid-sized and enterprise clients across industries, with roughly 1,000 strategists, media planners, data scientists and creative leads. Anthropic's customer case study on the company describes a problem of scale: these people spend significant parts of the day on repeatable work, such as drafting creative briefs, QA-ing media plans, pulling client reporting and summarizing campaign data.

CTO Ben Vincent set a numeric test for what deserved automation: "If you're doing something more than three times, you should try to automate it." CEO Dan Gilbert wanted the rule applied to the whole business and not only to the engineering organization.

Brainlabs arranged its answer in two layers. The foundation was Claude Cowork, to which employees hand recurring tasks and from which they collect finished work. On top sat skills, the custom automations that extend what Claude can do and that employees wrote themselves. Workshops walked strategists, planners and creative leads through how Claude could plug into the tools they were already using.

Three arrangements opened the skills layer to staff outside engineering. Every skill was made readable by everyone. "We've made all of them open," Vincent said. "Anyone in the company can go in and read the details of any skill." A "suggest a skill" process let any employee propose a new automation without going through engineering. An org-wide skills guideline set the bar for quality.